A later `user` message is the channel that carries subagent results in a non-blocking coding agent built on Claude Fable 5.1. In this design the lead agent, the one that delegates, starts a subagent with a tool that returns immediately, so the finished work is not available at launch time. Once a subagent's result is ready, the harness passes it back to the lead in a subsequent message with the `user` role.